**I'm writing a custom subagent for Claude Code and I don't want it to pick up all of our CLAUDE.md instructions. Is there a switch for that?**

There is, and it's called `omitClaudeMd`. Claude Code 2.1.271 added it in two places: an agent's frontmatter and the JSON passed to `--agents`. It lets custom subagents and plugin subagents run without the user, project and local CLAUDE.md files. One category is unaffected: managed policy files still load. So the option removes those three levels of CLAUDE.md from the subagent, but it can't be used to run a subagent without managed policy files.